A spend reading of `"0"` from the Anthropic Terraform provider does not always mean a member spent nothing: it is also what appears while the reading is temporarily unavailable. A reading like `"12050.5"` shows fractional cents, up to three decimal places, because metered usage is left unrounded. Both come from `period_to_date_spend`, the attribute of each `items` row in `anthropic_effective_spend_limits` that gives current-period spend as a non-negative decimal string in the minor unit of `currency` (cents for USD).

```hcl
data "anthropic_effective_spend_limits" "report" {}

output "zero_readings" {
  value = [for r in data.anthropic_effective_spend_limits.report.items : r if r.period_to_date_spend == "0"]
}
```